`usage.list` under `client.beta.organization.analytics` in the Anthropic Python SDK queries the beta Usage and Cost Analytics API. The call below produces one row per model per day for September 1 through 7, 2026:

```python
client = anthropic.Anthropic()

rows = client.beta.organization.analytics.usage.list(
    starting_at="2026-09-01T00:00:00Z",
    ending_at="2026-09-08T00:00:00Z",
    time_bucket_width="1d",
    group_by=["model"],
    limit=10,
)

for row in rows:
    print(f"{row.starting_at} {row.group.model}: {row.usage.total_tokens}")
```

A model-and-day pair without usage gets no row. The output is not chronological: the row with the largest `total_tokens` prints first.